# Design note: one Create a Memory client for three platforms

A client that calls the Claude API's Create a Memory endpoint, which writes a text document (a memory) into a memory store, may target the direct Claude API, Claude Platform on AWS, or Google Cloud (Anthropic managed). Anthropic's curl examples for the three show which parts of the request can be shared and which belong in per-platform settings.

## Shared parts

The headers `Content-Type: application/json`, `anthropic-version: 2026-10-21` and `anthropic-beta: agent-memory-2026-07-22` appear in all three examples, so Google Cloud needs no version or beta value of its own.

The body can be built once as well. Google Cloud (Anthropic managed) takes the same pair of fields as the direct Claude API, `content` for the memory's text and `path` for its location, which starts with `/`:

```json
{"content": "content", "path": "/P"}
```

The Claude API path `/v1/memory_stores/{memory_store_id}/memories` ends every URL.

## Per-platform parts

| Platform | What precedes the Claude API path | Workspace ID |
|---|---|---|
| Direct Claude API | `https://api.anthropic.com` | Not sent in the example |
| Claude Platform on AWS | `https://aws-external-anthropic.$AWS_REGION.api.aws` | `anthropic-workspace-id` header |
| Google Cloud (Anthropic managed) | `https://claude.googleapis.com/v1/projects/{project}/locations/global/workspaces/{workspace_id}/invoke` | URL path |

For Google Cloud, the client should treat everything through `/invoke` as a base and append the Claude API path to it. The example fills the location with `global`, the project with `$ANTHROPIC_GOOGLE_CLOUD_PROJECT` and the workspace with `$ANTHROPIC_GOOGLE_CLOUD_WORKSPACE_ID`.

Workspace handling needs a branch. The AWS example sends the workspace ID in the `anthropic-workspace-id` header, whereas the Google Cloud example leaves that header out and carries both project and workspace in the path. Credentials differ by platform too: an Anthropic API key, AWS SigV4 signing, or a Google access token from the gcloud CLI.